**Why are there two different `scan_id` values in one plugin override event?**

*I pulled a `claude_plugin_security_scan_override_updated` activity from the Compliance API and the nested scan ID doesn't match the outer one. Is that a bug?*

No, the two fields describe different things. In the feed at `GET /v1/compliance/activities`, this activity records an administrator allowing a plugin version despite its security scan's verdict, or that allowance being revoked. The top-level `scan_id` names the scan whose verdict the decision applies to. The optional `scan` object is a snapshot of the scan in effect for that version at that moment, and it carries its own `scan_id`.

They diverge in two cases: a newer completed scan had replaced the allowed one, or the allowed scan was no longer on record.